**Trust a customer ID sent by the sandbox?**

*Token service for Linked billing. The sandbox calls it with a customer ID and gets that customer's access token back. Fine?*

No. A value that the sandbox sends must never decide which customer it serves. In Linked billing (Claude Platform OAuth, in beta), each linked customer has an OAuth access token that bills only them, and anyone holding it can bill that customer until it expires. Have your back end work out the customer from the sandbox's own identity, such as its pod identity. Then send that sandbox the access token of that one customer and no other customer's token.